The daylight saving (DST) edge case affects Claude Managed Agents scheduled deployments (beta), which fire agent sessions when a cron expression matches local wall-clock time. On a spring-forward day, a time that does not exist, such as 2AM, is skipped. On a fall-back day, a time that occurs twice fires twice. Where a missed or duplicated execution is unacceptable, there are two remedies: place the schedule outside the 1-3AM local window, or use UTC.